**Briefing for teams considering Clinical Trial Forecast**

*What it is.* Clinical Trial Forecast is a skill from Anthropic's anthropics/life-sciences GitHub repository, and it runs in Claude Science. Given a registered trial's NCT id (the ClinicalTrials.gov identifier), a question and a folder of source files, Claude estimates how likely the trial is to meet its goal. The response consists of a probability of success, a report with citations and the simulation model that produced the figure.

*What each machine needs.* The skill calls for Claude Science on Linux. It is untested on macOS, and Windows is not supported. Python 3 must be present with numpy, scipy and pandas, and the Delegation setting must be turned on in the session settings menu.

*How it is distributed.* Both installation routes use the file `clinical-trial-forecast-<version>.zip` from the repository's releases.

| Who installs | Where | Extra condition |
|---|---|---|
| An individual | Claude Science: Settings > Skills > Add skill > Upload a skill | None listed |
| An organization's admin | claude.ai: Organization settings > Plugins & skills > Upload a skill | The Skills switch on the Policy tab must be on |

*How to treat the number.* Running the skill twice on identical files produces different numbers. For a decision that matters, the skill's README advises running it more than once and comparing the results. Each run also ends with a closing message that lists the papers it wanted and could not find.